Duplicate skills, agents, and hooks linger after a `.claude/` setup becomes a Claude Code plugin, and removing them isn't always right. If some of your work happens where a repository plugin won't load, for instance `claude -p` in a CI checkout that was never trusted, leave every original alone. Otherwise, delete the copied skill, agent, and command files and your settings file's `hooks` object, but spare agents that use `permissionMode`, `hooks`, `mcpServers`, or `initialPrompt`, which plugin agents ignore. The signal to begin is that the plugin loads without the single-session `--plugin-dir` flag.